A link written into an agent's system prompt, or stored in a file, isn't enough for the agent to open it on self-hosted Claude Managed Agents. The same goes for a link found only in an MCP tool result. Sending the URL in a user message solves this, since user messages are one of four accepted sources, alongside custom tool results, search results and fetched pages. This rule on URL origins applies to the `web_fetch` tool.